**Uploading a Skill from the command line**

To turn local files into a Skill on the Claude API from a terminal, put the API key in the `ANTHROPIC_API_KEY` environment variable and post a multipart form to `api.anthropic.com`:

```bash
curl https://api.anthropic.com/v1/skills \
    -H 'Content-Type: multipart/form-data' \
    -H 'anthropic-version: 2026-10-21' \
    -H "Authorization: Bearer $ANTHROPIC_API_KEY" \
    -F 'files[]=@/path/to/file'
```

Replace `/path/to/file` with a real path; the uploaded files have to share one top-level directory with `SKILL.md` at its root. The key travels in the `Authorization: Bearer` header. This command invokes the beta Create Skill endpoint, `POST /v1/skills`.